The CONTRIBUTING.md file of the partner-built Zoom plugin, kept at `partner-built/zoom-plugin/` in the GitHub repository anthropics/knowledge-work-plugins, lets contributors use Claude or other AI assistants to create or improve skills. Under the heading "What Requires Human Review," it lists four areas of such AI-assisted work that a person must check: technical accuracy, real-world gotchas (common mistakes and limitations), business logic and security practices.